**I thought 128K output tokens was a hard ceiling for Claude. My job generates very long documents. Is there any way past it?**

The 128K ceiling on a model such as Claude Opus 4.8 is the synchronous Messages API limit. On the Message Batches API, a beta raises max output to 300k tokens. You enable it with this beta header:

```
output-300k-2026-03-24
```

These models support it:

- Claude Opus 5.5, Claude Opus 5, Claude Opus 4.8, Claude Opus 4.7 and Claude Opus 4.6
- Claude Sonnet 5.5, Claude Sonnet 5 and Claude Sonnet 4.6
- Claude Haiku 5.5

All three conditions matter: a batch request, the header and a listed model. If your long documents can be produced as batch work, submit them that way with the header set.